**How to tell whether a failed settings fetch kept a self-hosted Claude Code session from starting**

*Session won't start. I suspect the managed settings fetch. How do I check?*

Read Claude Code's last output, either in the session or in the runner's log. When a failed fetch of server-managed settings is the reason, the output includes this text:

```
Your organization requires remote managed settings to load, but they could not be loaded.
```

This check is relevant in Claude Code self-hosted environments (public beta on Team and Enterprise plans) where `forceRemoteSettingsRefresh` is `true`, the key that keeps a session from starting after a failed fetch. One known trigger is a Claude Tag channel session, because Anthropic's API refuses its request for server-managed settings.